**My laptop still runs Python 3.9. Is that fine for Anthropic's Claude customer support chatbot guide, and where does the key go?**

Python 3.9 falls below the stated requirement, so upgrade first: the guide needs Python 3.10 or later. The other prerequisite is a Claude API key, which you set as an environment variable named `ANTHROPIC_API_KEY`. With those two in place, one command installs the three required packages, `anthropic`, `streamlit` and `python-dotenv`:

```bash
pip install anthropic streamlit python-dotenv
```

That is the whole prerequisite list for building the Claude support chatbot: the key, the Python version and those packages.